**Single agent, no subagents, yet my Managed Agents stream just delivered `session.thread_status_idle`. Bug?**

Probably not. In Claude Managed Agents, a single-agent session's primary thread also emits `session.thread_status_idle` when it pauses at a session budget. The event carries a `stop_reason`, so check that field to see why the thread stopped.

It belongs to a family of four events that report thread status transitions: `session.thread_status_running`, `session.thread_status_idle`, `session.thread_status_rescheduled` and `session.thread_status_terminated`. These appear mostly in multiagent sessions, which is why the event can be a surprise. If your single-agent sessions have a budget cap, make sure the handler accepts the idle thread event rather than treating it as unexpected.